# Untrusted input in the KYC Screener template

Anthropic's `anthropics/financial-services` GitHub repository includes a managed-agent template called KYC Screener, with the slug `kyc-screener`. KYC stands for "know your customer". The agent has four jobs: it parses onboarding documents, runs the rules engine, screens for sanctions and PEP (politically exposed person) matches, and flags gaps.

The template's security design begins with a single assumption: onboarding documents are untrusted. To act on that assumption, it splits the work into three isolated tiers, named `doc-reader`, `rules-engine` / Orchestrator, and `escalator`. Each tier has its own list of tools and its own list of connectors, and only one of the three comes into contact with the untrusted material.

That tier is `doc-reader`, and it has the shortest tool list in the template. It can use `Read` and `Grep` and nothing else, and it has no connectors. Its output is constrained as well. What `doc-reader` returns is JSON that is capped in length and validated against a schema. The other two tiers, `rules-engine` / Orchestrator and `escalator`, do not touch the untrusted documents.

The template also states a limit on what its result means. Under the label "Not guaranteed", its README says: "this agent recommends a risk rating; the compliance officer decides." A rating from KYC Screener is therefore a recommendation, and the decision belongs to the compliance officer.